# Turning a description of your family into a gift list with Claude

Claude can take a plain description of the people you are shopping for and produce a personalized shopping list. The description usually covers each recipient's age, interests and habits, along with any constraints. One entry might read: "Dad (67), impossible to buy for, likes golf and grilling, diabetic so no candy." From a handful of entries like this, Claude builds a list organized by recipient. It names specific products, explains why each one suits the person, and adds a store-run strategy, meaning a plan for which stores to visit so that you make as few trips as possible.

No setup or special context is required. You can open Claude, describe your recipients and start brainstorming. Web search and the Apple Notes and iMessage extensions (available in Claude for Desktop on a Mac) add capabilities, but they are optional.

Two things in the prompt shape how useful the list is.

The first is detail. A category such as "Really into skincare lately" is a good start. "Just started using retinol and complains about dry winter skin" is better, because it tells Claude what the person is doing and what bothers them. The more specific the context, the more targeted the suggestions.

The second is budget. State it at the start, either per recipient ("$50 per person") or per gift ("$15-20 per item"). Claude filters its suggestions to fit the figure, which keeps appealing but unaffordable ideas off the list.